**Delete** removes a self-managed seat tier, one that a Claude for government organization manages itself, entirely and permanently. Go to **People > Tiers**, open the tier, and click the button. The delete is refused if any users are still assigned to the tier or if any group mapping on the **Group mappings** page points at it. Reassign or remove those references first, then delete the tier.